Before renewing a customer contract, the developer of a detection-rule writing service reprices a typical month: 100 million input tokens, 20 million output tokens, and 400 million tokens reused from earlier requests and billed as prompt cache reads. The organization is verified for Claude Mythos access and is comparing two versions.

Claude Mythos 5.2 charges $8 USD per million input tokens, $40 USD per million output tokens and $0.20 USD per million cache-read tokens. The three items come to $800, $800 and $80, or $1,680.

Claude Mythos 5.1 charges $10, $50 and $0.25 USD for the same units, which gives $1,000, $1,000 and $100, or $2,100.

Cache reads are priced per model, so neither figure carries over to other models. The comparison also assumes equal token counts, so the developer re-baselines cost after switching.